**Q: New to this API. How do I see what channels exist in Zoom Video Management, and how do I make a new one?**

Both tasks use the same path, `/video_management/channels`, and the HTTP method decides which one happens. In the Zoom Video Management API, as inventoried by the Zoom plugin for Claude in Anthropic's knowledge-work-plugins repository, a GET request lists channels and a POST request creates a channel:

```
GET  /video_management/channels    listVideoChannels
POST /video_management/channels    createChannel
```

The names on the right are operation IDs, the identifiers each call carries in Zoom's OpenAPI document. The list operation is `listVideoChannels` and the create operation is `createChannel`. Both belong to the Channels tag, and both paths are relative to the base URL `https://api.zoom.us/v2`.